An admin-level service account for Claude automation can be created along with the federation rule that targets it. In the Claude Console wizard, choosing `org:admin` as the OAuth scope under **Advanced rule options** leads to a new service account with the Admin organization role, or a prompt to pick an existing admin one. Keep the rule tied to exactly one workload identity, never a wide pattern. You reach the wizard through **Connect workload** on the Workload identity page, `platform.claude.com/keys/workload-identity`.